Eleven tools, all named with the `tasks_` prefix, appear on one Slack task management listing in the Claude marketplace. Three of the names start with `tasks_complete`: `tasks_complete` itself, `tasks_complete_for` and `tasks_complete_for_all`. The other eight are `tasks_acknowledge`, `tasks_create`, `tasks_delete`, `tasks_info`, `tasks_list`, `tasks_log_time`, `tasks_reopen` and `tasks_update`. Together they form the tool list of the Chaser plugin for Claude, Chaser being a Slack-native project management and task app.